Attribution to your own documents has to be requested explicitly in the Claude API, because it is disabled by default. When a request carries three retrieved passages, all three need it switched on; a mix of on and off within that request is not allowed. The switch is the `enabled` boolean of the optional `citations` object, added to every `search_result` block (the content block that holds a retrieved passage):

```json
"citations": {"enabled": true}
```